**How to Connect Akil — New York City to Claude**

Akil — New York City, offered in the Claude plugin marketplace, lets you explore NYC public records from within Claude. These steps cover setup and first use.

1. **Check Claude's requirements.** Akil charges nothing to connect. You do not need a credit card, and you do not need a paid Akil plan. Claude, however, may have plan or workspace requirements of its own.

2. **Open the listing.** Find Akil — New York City in the marketplace and select "Add to Claude," which opens in a new tab.

3. **Sign in.** You have two options: Google or an email code. If you have never used Akil, your free account is created during sign-in.

4. **Choose a subject.** Akil covers public schools, organizations, properties and permits, neighborhood context, and city contracts and spending. It presents these records with source references, context, and coverage limits.

5. **Review before concluding.** Akil's listing asks users to check four things before they draw conclusions: the source references, the reporting periods, the coverage, and the result limits.

6. **Treat empty answers with care.** The listing's warning reads, "No results does not prove that no records exist." When a search returns nothing, you have learned only that this search found nothing, and matching records may still exist.